For two weeks, a wine importer's Claude Enterprise scorecard showed no usage for one model, and managers concluded that staff had stopped using it. The cause was a stray character in the model name stored in the job's settings.

The legacy Claude Enterprise reports would have exposed the slip, because they return a 400 error for an unrecognized `models[]` name. The Usage and Cost Analytics API (beta; `/analytics/usage` and `/analytics/cost`) raises no error. An unrecognized name simply matches nothing, so a typo looks like zero usage.

The developer can check configured names against the models that have data by grouping without the filter, here in Python:

```python
rows = client.beta.organization.analytics.usage.list(
    starting_at="2026-09-01T00:00:00Z",
    ending_at="2026-09-08T00:00:00Z",
    group_by=["model"],
    limit=1000,
)
seen = {row.group.model for row in rows}
```

A name missing from `seen` is either misspelled or had no usage that week.